An upgrade ticket at a wine retailer moves its tasting-notes writer from `claude-opus-4-5-20251101` to `claude-sonnet-4-6`. The developer finds a routine that picks up half-finished notes after network drops and wonders how much of it to rewrite.

Only the middle step needs work. Recovery of an interrupted Messages API stream follows one capture-and-resume strategy across generations: save the content received, build a continuation request, then stream the remainder. The difference lies in where the saved text goes. Claude 4.5 and earlier models take it as the beginning of a new assistant message. Claude 4.6 and later models take it inside a user message, together with an instruction to continue from where the response stopped.

So the saving and resuming code stays, and the request builder changes role and adds the instruction. On either generation, streams with structured outputs or strict tools are discarded and re-sent.